An advertising sales analyst at a news publisher prepares a monthly briefing for sponsors whose spots run alongside the site's videos. Before trying to pull those figures through Claude, he wants to see whether advertising data is within reach at all.

The publisher uses Brightcove, and the Brightcove MCP server, which connects Claude to a Brightcove account, has a group of ad insights tools. The Brightcove plugin's listing in the Claude marketplace names these among them:

```
ad_insights_get_key_metrics
ad_insights_get_attention_index
ad_insights_get_ad_placement_rate
ad_insights_get_impact_chart
ad_insights_list_milestones
```

The same listing shows an account tool, `accounts_list_user_accounts`. These are a small part of the roughly 460 tools that the server exposes across the Brightcove platform. The analyst works with them by asking Claude in plain language, and every action runs under his Brightcove account's permissions.